**String matching feels crude. Shouldn't I prefer a smarter grader?**

I've built a few evals for Claude and always skipped simple code checks in favor of having a person or a model judge. Am I right to rank code last?

The Claude Cookbook recipe "Building evals" (March 3, 2024) ranks it first. It calls code-based grading, which scores outputs with standard code such as string matching and regular expressions, by far the best method if you can design an eval that allows for it. The reasons given are that it is very fast and highly reliable. The limit is applicability: many evaluations do not allow this style of grading. For those, the recipe describes human grading and model-based grading as the other two common methods.